During a cleanup sprint, Arjun opens a pull request that normalizes URLs in his company's OAuth configuration. One line turns `https://auth.example.com` into `https://auth.example.com/`. His reviewer, Lena, remembers that several customers already have their employees connected to the company's Claude connector automatically, and she blocks the merge.

Those customers use Enterprise Managed Auth, available on Claude Team and Enterprise plans, in which Claude hands the authorization server a signed identity assertion and gets an access token without a consent screen. The line Arjun touched is the `issuer` value in the authorization server metadata.

Once a connector supports Enterprise Managed Auth, `issuer` must not change, even by a trailing slash. A change stops Claude-issued sign-ins, the ones where Claude itself signs the assertion, for customers who are already set up. Arjun restores the original value and excludes that field from his cleanup.